**Delegating Git worktree creation to Claude Code**

A worktree creation prompt asks Claude Code to set up a Git worktree, which is a complete project copy in a separate directory with its own branch. The prompt covers three jobs: creating the worktree in a specific folder, symlinking dependencies that Git doesn't track, and launching VS Code there.

```text
Create a new git worktree named feature_a in the .trees folder.
Stop if it already exists.
Symlink .venv into the worktree directory.
Launch a new VS Code instance in that directory with the "code" command.
```

The symlink step brings in `.venv`, an example of a dependency outside Git's tracking.